At startup, a board-game rules explainer on Azure Kubernetes Service (AKS) crashes because it cannot find the path of its identity token. Its developer had annotated a service account but left the pod definition untouched.

Entra Workload Identity, the AKS route to the Claude API through Workload Identity Federation (WIF), needs both manifests:

```yaml
apiVersion: v1
kind: ServiceAccount
metadata:
  name: claude-inference
  namespace: inference
  annotations:
    azure.workload.identity/client-id: <IDENTITY_CLIENT_ID>
---
apiVersion: v1
kind: Pod
metadata:
  name: inference-worker
  namespace: inference
  labels:
    azure.workload.identity/use: "true"
spec:
  serviceAccountName: claude-inference
  containers:
    - name: app
      image: your-registry/inference-worker:latest
```

The annotation holds the user-assigned managed identity's client ID. The pod must both carry the label and run as that service account. Once those conditions hold, the `azure-workload-identity` webhook injects `AZURE_FEDERATED_TOKEN_FILE`, `AZURE_CLIENT_ID` and `AZURE_TENANT_ID`. The first variable points to the Kubernetes-projected service account token.